**I remember Claude Code just eating RAM until it got killed when we piped a bad stream into `--input-format stream-json`. Does it still do that?**

That was the behavior before v2.1.257. In those versions, a `claude -p --input-format stream-json` run kept buffering stdin that had no newline, with no upper bound, so memory climbed until the process crashed or something killed it. From v2.1.257 on, Claude Code gives up once more than 268,435,456 characters arrive without a newline. It writes `Error: stream-json input carried over 256M characters with no newline` to stderr and exits with code 1. If you still see unbounded memory growth from newline-free input, check whether your Claude Code version is older than v2.1.257.